A custom tool call that has been answered must not be run, and in Claude Managed Agents (beta) the server's answer can come down the stream ahead of the call. A C# loop guards against this with a `HashSet<string>` of finished call IDs, which it consults before handling any call. The set is filled from each `BetaManagedAgentsUserCustomToolResultEvent`, whose ID is also taken out of the client's dictionary of approved calls.

```csharp
// Cases of switch (e.Value). closed is the HashSet<string>; approved maps IDs to approved calls.
case BetaManagedAgentsAgentCustomToolUseEvent call when !closed.Contains(call.ID):
    await Handle(call); // your function: act on the call's permission
    break;
case BetaManagedAgentsUserCustomToolResultEvent result:
    approved.Remove(result.CustomToolUseID);
    closed.Add(result.CustomToolUseID);
    break;
```